**Q: Is fast mode on Claude Opus 5 a finished feature? I'd like to plan our Claude Code budget around it, and I have some feedback too.**

Fast mode for Claude Opus 5 in Claude Code is a research preview, so treat your plans as provisional. The feature may change based on feedback, its availability and pricing are subject to change, and the underlying API configuration may evolve.

The research preview label applies to Opus 5 specifically. Fast mode for Claude Opus 5.5 and Claude Fable 5.2 is available. Console organizations using Opus 5 also need provisioned access; until they have it, fast mode requests on Opus 5 hit the fast mode rate limit and fall back to standard speed.

Send issues or feedback through Anthropic support.